A grants coordinator has written, by hand, the main funding concern for each of 40 applications. Her developer colleague is building a test of Claude's extraction, with a second model checking each answer, and asks whether to show that model her sentences. She worries that a correct answer phrased unlike hers would be marked down.

Claude Academy's Meridian example eval leaves the expected answer out of the prompt for its LLM judge, the second model that decides whether an answer is right. The prompt holds only the report, the answer, and the rubric, the written rules for correct and incorrect. The judge decides from the report itself, so an answer doesn't lose credit just for different wording. Her sentences should still be kept. They are the record of the right answer when she grades a sample by hand to check the judge.